A workspace rate limit on Claude Platform applies to requests per minute, input tokens per minute or output tokens per minute within one workspace. The Claude Console edits it next to a model, in three steps:

1. Open Rate limits at `platform.claude.com/spending/rate-limits`.
2. Select the workspace in the **Workspace** dropdown menu.
3. Click **Edit** beside the model.

Such a limit can keep the workspace below the organization's limits but cannot raise them.